**Q: I heard plugin-dev's skill-writing guide includes the complete skill-creator material somewhere, apart from its main file. Is that correct?**

That's correct. The skill-development skill in the plugin-dev plugin, found in the GitHub repository anthropics/claude-plugins-official, bundles a reference file named `references/skill-creator-original.md`. It holds the full original skill-creator content, and the skill's SKILL.md points to it for the complete skill-creator methodology. A `references/` folder in a skill holds documentation meant to be loaded into context as needed. The arrangement matches the progressive disclosure that skill-development recommends for other skills: core concepts stay in SKILL.md, detailed documentation goes in `references/`, and SKILL.md names those files so that Claude knows where to find them.